The monthly bill for a bike-share company's rider help bot rose right after the team changed the model name from Claude Opus 4.8 to Claude Opus 5. Ticket volume was flat, answers were no better, and nobody had touched the system prompt.

The unchanged prompt is the first thing to examine. Anthropic tested this case in August 2026 on 44 support tickets with deterministic grading, under six system prompts that each added one pattern common in prompts for older models to the same clean prompt. Prompts written for Claude Opus 4.8 cost 36% more per ticket on Claude Opus 5 than on Claude Opus 4.8, and accuracy did not change.

The fitting step is a prompt audit: reread the system prompt against the model now running it, remove instructions written for the older one, then compare cost per ticket and accuracy before and after.